**When `/model default` is refused in Claude Code**

You type `/model default` in Claude Code, or choose the Default row of the `/model` picker, and the session stays on the model it was already running. Your organization's administrator-managed settings can cause this refusal, and Claude Code reports it with a message that begins `Can't switch to the default model`. To learn what blocked the change, read the text following the colon. It points to a managed deny list (`deniedModels`), a managed allowlist (`availableModels`), or a failure to read the managed settings at all.